**Claude Code Q&A: early changes to hooks**

*My understanding is that SubagentStop wasn't a separate trigger when Claude Code hooks launched, and that it was carved out of Stop afterwards. True?*

True. Hooks were released in Claude Code 1.0.38, and version 1.0.41 then split Stop hook triggering into two, Stop and SubagentStop. That release made two further changes to hooks. Each hook command could be given its own optional timeout configuration, and hook input gained `hook_event_name`. Another hook, PreCompact, followed separately in version 1.0.48. The sequence is thus the Stop and SubagentStop split, per-command timeouts and `hook_event_name` in 1.0.41, then PreCompact in 1.0.48.